AI performs well in some situations and runs into limits in others, and a person looking for a quick reference on what lies behind that difference can find one on Claude Academy. The material is a tutorial that surveys all four properties in full. It is called "The 4 Properties of AI" and is part of the "How AI works" collection.